A developer at a furniture maker asks Claude to pick the best assembly guides by number, then looks for the numbers between an opening and a closing tag. His parser finds nothing, because the closing tag never appears in the reply.

He copied the reranking call from the Claude Cookbook guide "Retrieval augmented generation" (July 2, 2024), where `claude-haiku-5-5` reorders search results. That call sets `stop_sequences=["</relevant_indices>"]`, and the stop sequence trims the closing tag. The reply looks like `<relevant_indices>1, 4, 7`. The guide's Python code therefore keeps whatever follows the opening tag, splits it on commas and converts each item to `int`:

```python
response_text = get_text(response).strip()
indices_str = response_text.split("<relevant_indices>")[-1].strip()
relevant_indices = []
for idx in indices_str.split(","):
    try:
        relevant_indices.append(int(idx.strip()))
    except ValueError:
        continue  # Skip invalid indices
```

`get_text` is the guide's helper for getting the reply text from the response. For the example reply, the list becomes `[1, 4, 7]`.